**Getting a PIN and session ID from the Zoom Cobrowse SDK**

A `pin` string and a `sessionId` string come back together, in an object of the form `{ pin: string, sessionId: string }`, when a cobrowse session is started with the Zoom Cobrowse SDK. The call is made with `await` and takes no arguments in the example from the Zoom plugin's API reference (Anthropic's `knowledge-work-plugins` repository), where `cobrowse` is the initialized SDK object:

```javascript
const session = await cobrowse.startSession();
```

The method that begins the session and yields those two values is `startSession()`.